`pandoc` and headless LibreOffice convert documents in Claude Managed Agents (beta) cloud sandboxes, with LibreOffice handling office formats. PDFs are processed by `qpdf` and the Poppler utilities `pdftotext` and `pdftoppm`. `ffmpeg` handles audio and video, and ImageMagick (`convert`, `identify`) manipulates images. TeX Live supplies `pdflatex`, `xelatex` and `latexmk` for typesetting. `tesseract` performs optical character recognition (OCR) and comes with English language data.